The `model` field of `agents.create()` in Claude Managed Agents has two accepted forms. As a bare string it is simply a Claude model ID. As an object it takes `id` together with `speed`, `effort` and `inference_geo`, and this form is the one to use when any of those three settings is needed. In TypeScript:

```ts
// Bare string: only the model ID
model: "claude-opus-5-6"

// Object: the ID plus extra settings
model: { id: "claude-opus-5-6", effort: chosenEffort }
```